The Bitsight MCP server, which connects Claude to an organization's Bitsight data and the full Bitsight API, works with four Bitsight offerings. They are Security Posture Management (SPM), Continuous Monitoring (CM), Vendor Risk Management (VRM), and Bitsight Threat Intelligence (CTI). Users reach the server through the Bitsight plugin in the Claude marketplace.